Claude Platform on AWS lists sixteen models for the computer use tool, which lets Claude take screenshots and send mouse and keyboard input to a desktop through the Messages API. Eleven are available: Claude Fable 5.2, Fable 5.1, Fable 5, Opus 5.6, Opus 5.5, Opus 5, Opus 4.8, Sonnet 5.6, Sonnet 5.5, Sonnet 5, and Haiku 5.5. Five are in beta: Claude Opus 4.7, Opus 4.6, Opus 4.5, Sonnet 4.6, and Haiku 4.5. No Claude Mythos model is among them.